The Video SDK React Native 5-Minute Preflight Runbook is a checklist kept as `RUNBOOK.md` under `partner-built/zoom-plugin/skills/video-sdk/react-native/` in the anthropics/knowledge-work-plugins repository. It belongs to the partner-built Zoom plugin, a Claude plugin for planning, building and debugging Zoom integrations. Developers are told to work through it before deep debugging of a Zoom Video SDK React Native integration. The runbook describes itself as a recommended operational convention and not a required skill file, and it names `SKILL.md` as the skill's entrypoint.